A backend developer tested his file guard in Claude Code and watched it refuse a direct edit to `.env`. Then he wondered what would stop Claude from changing the same file through the shell.

His guard is a `PreToolUse` hook matching `Edit|Write`, a script that runs before those two tools, so shell commands fall outside it. To block some of those commands, he adds an `Edit` deny rule for each path under `permissions.deny` in `.claude/settings.json`. The rule `Edit(/.env)` covers the `.env` in the project root, and every other protected path gets a rule of its own.

Deny rules narrow the gap without closing it. Even with them in place, Claude can change `.env` in other ways. His next step is to configure the Claude Code sandbox, which limits which files commands can write to.